`long_running_tool` is the example that SEP-1686 (created 2025-10-20) used to show how a Model Context Protocol (MCP) server could support status checks and late retrieval before tasks. The server splits it into three separate tools:

```text
start_long_running_tool
get_long_running_tool_status(token)
get_long_running_tool_result(token)
```

The first starts the work and returns a tracking token such as a job ID. The second accepts the token and returns the current status. The third accepts the token and returns the result, if it is available. SEP-1686 treated this as a compromise, because it leaves polling to the agent.